**Our retry code puts the partial streamed text into an assistant message so Claude picks up from there. We're moving from Claude 4.5 to a Claude 4.6 model. Same trick?**

No, that step changes. With Claude 4.5 and earlier models, you resume an interrupted Messages API stream by including the partial response as the beginning of a new assistant message. With Claude 4.6 and later models, the partial response goes in a user message, along with an instruction to continue from where the model left off.

The surrounding steps stay as they are: save the content received before the error, send the continuation request, then stream the remainder. Update the part of your code that builds the continuation request.